The `custom-connector` skill in the Claude for Manufacturing plugin sets two conditions on Tier 6 of its access ladder, the screen-level automation (RPA) rung that it otherwise recommends against. Claude is told to reach for Tier 6 only if the customer explicitly accepts its fragility and also confirms that it is permitted under their agreement with the vendor. The skill further instructs Claude to say plainly that the automation will break, and that it will break without a useful error.